Everyone, or the organizational units of the people with `roles/claude.admin`: a Google administrator picks between these when allowing the Claude Console app of Claude Models on Google Cloud (Anthropic managed). Covering everyone needs no change under **Scope**, where the top organizational unit stays selected. For the narrower choice, each organizational unit containing such a person gets its checkbox selected, which is done by way of **Select org units** and **Include organizations**.